**Questions and answers about the SearchAtlas Toolkit plugin**

*What does the plugin connect to?*
The SearchAtlas Toolkit, a plugin listed on the Claude marketplace, includes a connector called Searchatlas. Its destination is `mcp.searchatlas.com`.

*Does anything run without a command being typed?*
A hook named SessionStart is part of the plugin, and it runs when a session starts.

*Which commands does the listing name?*
The listing shows these commands:

- `/build-website`
- `/business-report`
- `/help`
- `/launch-website`
- `/my-account`
- `/onboard-client`

*How can a user see everything in a SearchAtlas account at once?*
The `/my-account` command produces an account overview. Six kinds of item are listed across the account: OTTO projects, brand vaults, GBP (Google Business Profile) locations, PPC (pay-per-click) campaigns, content artifacts and AI visibility projects. A quota summary comes with the overview.

*How is a new client added?*
The command for this is `/onboard-client`, which takes the form of a guided wizard for onboarding a new client into SearchAtlas.

*Must the client already have a brand vault?*
No. A brand vault holds a brand's data in SearchAtlas, and `/onboard-client` supports two paths. On one, it automatically pulls full brand data from a SearchAtlas brand vault that already exists. On the other, it builds a brand vault from information entered manually.